**Who do we talk to about running Claude Managed Agents self-hosted? And if another team here was already approved, do I need to ask again?**

Requests for access to self-hosted Claude Managed Agents go through your Anthropic account team, so contact them if your Claude Console organization doesn't have access yet.

For the second part, check whether you belong to the Claude Console organization that was granted access. If you do, sign in to the Claude Console at https://platform.claude.com and switch to that organization. The switch is a step of its own. After it, reload the self-hosted documentation page that you were trying to read.